**Q: My integration still sends `mcp-client-2025-04-04` to reach MCP servers from the Claude Messages API. That's the current header, right?**

It isn't anymore. `mcp-client-2025-04-04` identifies the previous version of the MCP connector, and that version is deprecated. The MCP connector, which links the Messages API to remote Model Context Protocol (MCP) servers without a separate client, is still in beta, and its listed beta header is `mcp-client-2026-11-21`. In the Python SDK, beta headers go in the `betas` list of `client.beta.messages.create`. When you update, check the request shape too: the current feature expects servers in the `mcp_servers` array and a matching `mcp_toolset` entry in the `tools` array.